**If one worker in Valuation Reviewer has to open the untrusted GP documents, what is it allowed to do, and what does it hand back?**

That worker is `package-reader`, the tier of the Valuation Reviewer managed-agent template (anthropics/financial-services) that touches the untrusted GP valuation packages. Its permissions are narrow: it has the `Read` and `Grep` tools only, and it has no connectors. It cannot write files, since `Write` and `Edit` are not among its tools. Its output is constrained as well. `package-reader` returns JSON that is capped in length and validated against a schema.